**We just added our bucket for Enterprise Frontier Safeguards on the Claude Platform. Are the protections in force right away, or is there a gap I should know about?**

There can be a gap. Anthropic's Enterprise Frontier Safeguards (EFS) makes three guarantees: zero data retention, no operator human review, and no training on your data. All three apply only once EFS is live with your own bucket. On the Claude Platform, a new bucket usually takes effect within 10 minutes, but it can take longer. Until it does, data might go to Anthropic-managed storage.